**Step 2, "Merge two subagents", in the single-agent-loop-kit**

"Merge two subagents" is step 2 of the skill in Anthropic's single-agent-loop-kit, a reference implementation for moving a multi-agent system toward one agent loop. The step lives in `skill/steps/02-merge.md`. It applies to a subagent row whose verdict is `merge:<other>`, meaning the two subagents chain on each other's output, read the same data, or run together in most traces. Merges are carried out one pair at a time.